**Why a first-turn Python call reports zero transformations**

The Python program below prints a count of 0, and that's the expected result. An opening turn to Claude Opus 5.6 contains no earlier thinking, so the Claude API has nothing to check against the `system`, `tools`, and messages that preceded it. The count comes from `response.input_transformations`. The beta option that has the API drop thinking blocks failing this prefix check is `prefix_mismatch_behavior`, set to `"drop_block"`.

```python
import anthropic

client = anthropic.Anthropic()

response = client.beta.messages.create(
    model="claude-opus-5-6",
    max_tokens=16000,
    thinking={
        "type": "adaptive",
        "block_binding": {"prefix_mismatch_behavior": "drop_block"},
    },
    messages=[{"role": "user", "content": "Factor 5040 into primes."}],
    betas=["thinking-binding-controls-2026-08-01"],
)

print(f"Input transformations: {len(response.input_transformations or [])}")
```